Every Google identity token records its intended recipient in the `aud` claim, and a token meant for another consumer should be rejected when presented for Claude API access. A workload using Workload Identity Federation (WIF) chooses that recipient when it fetches the token, as in this gcloud command:

```bash
gcloud auth print-identity-token \
  --audiences="https://api.anthropic.com" \
  --include-email
```

Copying that same string, character for character, into the Anthropic federation rule causes tokens issued for anyone else to be turned down. The field that receives it is `audience`, inside the rule's `match` block.